**`SDKCompactBoundaryMessage` and `"compact_boundary"`**

`SDKCompactBoundaryMessage` is the TypeScript form of the Claude Agent SDK's compact boundary message, which indicates when conversation history was compacted. The Python SDK represents the same signal differently: it yields a `SystemMessage` whose subtype is `"compact_boundary"`. The compact boundary message is one of the regular message types, so it is delivered even when partial message streaming is not enabled.